The `content` field of a Model Context Protocol (MCP) tool result is a list of block types, so it can hold more than text. The Ruby MCP client tutorial forwards only the text items to Claude, joined by newlines, and converts the value with `to_s` when it is not an array:

```ruby
tool_result_content = result.dig("result", "content")
result_text = if tool_result_content.is_a?(Array)
  tool_result_content.filter_map { |content_item| content_item["text"] }.join("\n")
else
  tool_result_content.to_s
end
```